EFS, short for Enterprise Frontier Safeguards, is in beta on Claude Models on Google Cloud (Anthropic managed) and open only to eligible organizations. Apply first if Anthropic hasn't approved yours. Use is restricted to your organization's internal purposes unless Anthropic approves your company to offer EFS to customers. The feature is available under your agreement with Anthropic, such as the Internal use only terms, the Commercial Terms of Service and the Service Specific Terms.